**Lecture notes: one line of `tools` and what it grants**

Today's example is the documented coding agent for Claude Managed Agents (beta), written with the Python SDK. The variable `client` is a configured SDK client.

```python
agent = client.beta.agents.create(
    name="Coding Assistant",
    model="claude-opus-5-6",
    system="You are a helpful coding agent.",
    tools=[
        {"type": "agent_toolset_20260401"},
    ],
)
```

`client.beta.agents.create` is the Python method that creates an agent. Students who prefer the command line can do the same with curl or the `ant` CLI.

**Point 1: the entry stands for a whole toolset.** `agent_toolset_20260401` is the type of the pre-built agent toolset. That single item lets the agent write code, read files, search the web and more.

**Point 2: the list can be mixed.** The `tools` field combines three kinds of tool: pre-built agent tools, MCP (Model Context Protocol) tools and custom tools.

**Point 3: a permission policy applies even though none was written.** With nothing configured, the toolset runs under `always_allow`. The create response confirms this on the tool entry with `"default_config": {"permission_policy": {"type": "always_allow"}}`. A different policy has to be configured explicitly.

**Point 4: the call contains no task.** The `system` value says what sort of agent this is, and it names no repository or bug. Behavior and persona are the system prompt's role. A request like "Find why the date parser fails on leap years" is sent as a user message, because user messages are where the work should be described.